An outdoor gear company is releasing a new tent and also hosting a webinar for retailers. One marketing assistant has to plan the emails for both.

Two templates in the email-sequence skill of Anthropic's Marketing plugin fit these jobs. The product launch template is 4-6 emails over 2-3 weeks: a teaser or pre-announcement, the launch announcement with full details, a feature spotlight or use case, social proof and early results, a limited-time offer or bonus, and a last chance or reminder.

The event follow-up template is shorter, at 3-4 emails over 7-10 days. It starts with a thank you that includes key takeaways or recordings, continues with a resource roundup from the event and a related offer or next step, and finishes with a feedback survey. The assistant can run `/email-sequence` for each, and the skill has Claude adapt the frameworks to her goal and audience.